`output_format` and `output_config.format` are two names for two layers of JSON outputs. The first is the argument of `client.messages.parse()` in Anthropic's Python SDK and accepts a Pydantic model. The second is the field that the Claude API receives. The SDK transforms the model's schema, sends it in that field, validates the response and places the parsed model in `parsed_output`. Below, `client` is `Anthropic()` and `ContactInfo` is a Pydantic model.

```python
response = client.messages.parse(
    model="claude-opus-5-6",
    max_tokens=1024,
    messages=[{"role": "user", "content": "Extract: John Smith, john@example.com"}],
    output_format=ContactInfo,
)
print(response.parsed_output)
```